# Health Connect as Claude for Android's source of health data

Health Connect is the central place where Android keeps health and fitness data. Fitness apps and wearables, among them Fitbit, Samsung Health, and Google Fit, feed their information into this single, secure location. Claude for Android reads health data through Health Connect, so any app that a person has linked to Health Connect contributes data that Claude can see. Someone who hasn't set up Health Connect can look for it in the device settings or download it from the Google Play Store.

The health features are in beta. They are offered only on the Pro, Max, and Ultra plans, need Android 14 or later, and are limited to users in the US.

Once the person grants permission, Claude can read six categories of data:

| Category | Data types |
|---|---|
| Activity metrics | Steps, distance, floors climbed, active calories, exercise duration |
| Workouts | Type (running, cycling, strength training, and others), duration, distance, heart rate data, calories burned |
| Vitals | Heart rate, resting heart rate, heart rate variability (HRV), blood pressure, respiratory rate, blood oxygen |
| Body measurements | Weight, height, body mass index, body fat percentage |
| Sleep | Total sleep time, sleep stages, time in bed |
| Nutrition | Calories consumed, macronutrients, hydration, and micronutrients if they are tracked |

The access runs in one direction. Claude can read these entries, but it cannot add new ones to Health Connect or change existing ones. Claude is also not a medical device and cannot give medical guidance, so a licensed professional should always be consulted.